**Filtering on `block.name == "computer"` matches nothing**

My Python filter never fires with `computer_toolset_20260801` on the Claude API, though the response clearly contains tool calls. Isn't the tool called "computer"?

With this toolset, `name` holds the member, meaning the specific action such as `scroll` or `key`. The word `computer` appears in `toolset_name`. Walk through `response.content` and test the block type together with that field:

```python
for block in response.content:
    if block.type != "tool_use" or block.toolset_name != "computer":
        continue
    content = handle_computer_action(block.name, block.input)
```

`handle_computer_action` is your own function that performs the action. The `continue` suits a request that declares only the computer toolset; if you add other tools, route their calls at that point. The same field separates computer calls from browser use calls sharing a name like `screenshot`.